A developer at a logistics company wants to prototype a tool that calls Claude from code to sort delivery complaints. His manager has two worries: that each employee has a separate small allowance that must be tracked, and that the experiment will inflate the company's subscription bill.

Neither worry applies to the monthly Claude API credits on a Claude Team plan. The credits for all seats are pooled into one monthly balance, so there is a single amount for the organization and no per-person split to follow. That pooled balance is capped at $500, which means a larger team does not receive more than $500 in a month. The Claude API usage is never charged to the Claude plan, so the prototype's calls do not land on the Team plan bill.